# Two authors, one system prompt: computer use instructions in the Claude API

A request to the Claude API that declares the computer use tool, `computer_toolset_20260801`, ends up with a system prompt written partly by the API and partly by you. The API's part is specific to computer use. It resembles the tool use system prompt, and it opens by telling Claude that its functions include a sandboxed computing environment and that it cannot inspect files or reach external resources except by invoking those functions. Your `system` parameter is still respected and goes into the combined prompt.

Your part is the place for knowledge that lasts across tasks. When the same problems keep appearing, or when you know ahead of time what Claude will be asked to do, write explicit tips for those cases there. It is also where you ask for a closing screenshot on every batch action, meaning a turn in which Claude requests several actions.

```python
response = client.messages.create(
    model="claude-opus-5-5",
    max_tokens=4096,
    system=(
        "End each group of actions with a screenshot so you can "
        "verify the result before continuing."
    ),
    tools=[{"type": "computer_toolset_20260801"}],
    messages=messages,
)
```

This Python example uses Claude Opus 5.5, which on the Claude API accepts only this toolset version.

The task itself should be well defined, with explicit instructions for each step. Repeatable work benefits from example screenshots and tool calls taken from successful runs.

One habit deserves its own instruction. Claude models doing computer use, Claude Opus 5.5 among them, sometimes carry on as though an action worked without checking. The remedy is to prompt for a routine: screenshot after each step, say in one sentence what is visible and whether the step succeeded, try again on failure, and advance only after confirming success.